A finance operations developer, Bram, notices that last month's spreadsheets came out in two layouts. His agent draws on one skill from Anthropic and one that his team wrote, and he wants a record of which revisions each session had.

Archive Session, the Claude Managed Agents beta call `POST /v1/sessions/{session_id}/archive`, returns the session with its `agent` object, which includes a `skills` list. In the example response, each entry has `skill_id`, `type` and `version`:

```json
"skills": [
  {
    "skill_id": "xlsx",
    "type": "anthropic",
    "version": "1"
  },
  {
    "skill_id": "skill_011CZkZFNu9hAbo3jZPRgTmx",
    "type": "custom",
    "version": "2"
  }
]
```

The first skill has type `anthropic` and the ID `xlsx`. The second has type `custom` and an ID prefixed `skill_`. Bram logs all three fields per entry and stores `version` as a string, matching the example.